The desktop extension submission form is the route for developers who want a desktop extension listed in the directory that users browse inside Claude Desktop. A desktop extension is a local MCP server for Claude Desktop. The form isn't the route for other kinds of integration: a plugin or a remote connector is submitted through the developer portal.